Diego publishes a weather-data server for the Model Context Protocol (MCP). He would like to tell clients how long his lists stay valid, but many of his users run client apps that haven't been updated in months, and he worries that an unfamiliar field will cause errors.

He can add `ttlMs`, the millisecond freshness hint from MCP proposal SEP-2549 (Final, created 2026-04-09). The proposal states that existing clients that do not understand the field will ignore it. MCP result objects permit additional properties through this index signature on the `Result` base type:

```
[key: string]: unknown
```

Diego therefore needs no separate response format for older clients. Updated clients SHOULD consider a result fresh for `ttlMs` milliseconds from receipt when the value is above 0, and the older ones skip the field. The SEP preserves the design as accepted, while the current MCP specification carries any later revisions.